Before any changes can be found, Claude needs to know what to watch and how to order it. The set can be accounts, champions or both. For accounts, a segment or domain list named by the seller can be used, and the default is "My Segments" or the seller's owned accounts. Ordering follows the seller's lead score for accounts, picked from a listing with objectType LeadScore; one clarifying question is asked if the choice is unclear, and the answer is reused. This setup, which begins by fetching `Me`, is Step 0 of the Common Room plugin's `watchlist` skill.